The cobrowse-sdk troubleshooting guide in the Zoom plugin for Claude lists four quick diagnostics for Zoom CoBrowse SDK issues. First, ensure that the SDK script or package is loaded. Second, verify role-specific JWT (JSON Web Token) generation on the server. Third, validate token expiry and clock skew, meaning a mismatch between system clocks. Fourth, confirm the session PIN flow between the customer and the agent.